Cmd+Option plus a digit sets the block style in Claude Docs on Mac, and Ctrl+Alt plus a digit does so on Windows. The digit 0 gives normal text, while 1 through 6 give heading 1 through heading 6. Cmd+Option+Return (Ctrl+Alt+Enter on Windows) collapses or expands a heading's section. That shortcut applies when the cursor is in a heading that has something under it.